**Catching up after a meeting without losing history**

Yuki, a technical writer, returns from a short call and can't remember where her Claude Code session stood. She has been running `/compact` just to get a summary, but that replaces her message history, which she wanted to keep.

The command that fits is:

```
/recap
```

It generates a summary for display in the terminal. Claude Code appends that summary as command output and leaves the message history in place. The cached prefix, meaning the unchanged start of the request that the API reuses through prompt caching, stays intact.

`/compact` works differently. It swaps the history for a summary, so the next request no longer shares a prefix with the old conversation and that layer of the cache is invalidated. Yuki can save `/compact` for moments when she no longer needs the older context.